**Twenty-one Zoom Scheduler operations in nine tags**

Three tags hold five operations each: availability, scheduled events and schedules. Six more tags hold a single operation each: analytics, Routing Forms, scheduling links, shares, team and users. Together these 9 tags make up 21 endpoint operations, which use 13 path templates. These figures describe the Zoom Scheduler API as inventoried in `references/scheduler.md`, part of the rest-api skill of the Zoom plugin in anthropics/knowledge-work-plugins.